**The exclusive-workspace checkbox and its dependency**

**Use this workspace exclusively for one of your customers** is a checkbox in the Claude Console that platforms offering Enterprise Frontier Safeguards (EFS) may find missing. It needs at least one user profile to exist, so create the customer's user profile first. Should the checkbox remain missing after the profile is created, ask your Anthropic account team.